**Copyright and license of the Train the Trainer kit**

The AI Fluency for pK-12 Train the Trainer kit on Claude Academy is copyright 2026 Anthropic and the American Federation of Teachers. It is released under the CC BY-NC-SA 4.0 license. The kit consists of a deck, a facilitator guide and a learner workbook for running an AI Fluency session with pK-12 educators.